Which part of the Claude API aims for 99.5 percent uptime? The figure is a target, and it is backed by computational resources that are prioritized for certain requests. Those requests come from organizations with committed per-minute token capacity, and anything beyond the committed amount goes to standard tier instead. The tier carrying this target is Priority Tier, a legacy offering on the Messages API for select models. Its commitments are not sold anymore, though current holders can use them until their contract ends.